**Q: Our launch script attaches the bucket to an EFS workspace and immediately fires a Messages API test call, which fails with 503 `storage_not_ready`. Should the script roll back?**

Have it wait and retry instead. With Enterprise Frontier Safeguards (EFS), Claude Messages API requests can return the 503 `storage_not_ready` error after a workspace gets a bucket, and the fix is to try again in a minute.

Add one more stage before the script opens the workspace to your customers: verify the setup before you send real traffic. The sequence is then to attach the bucket, retry in a minute if you get `storage_not_ready`, verify the setup, and only then route real requests.

Don't confuse this code with `storage_not_approved`, which is a 400 approval error with different causes and fixes.